To have a Claude Managed Agents session's work checked against stated criteria until it reaches a goal, a developer defines the target result and a rubric for judging it. A grader, separate from the working agent, then uses the rubric to assess the work until that result is achieved. This pairing of target and rubric is the feature called Outcomes.